**Seven UI functions and one command registration behind `/diff`**

Seven functions in the `ui` group of `$` are used by the plugin that provides Claude Code's `/diff` pane. In alphabetical order they are `ui.close`, `ui.focus`, `ui.invalidate`, `ui.log`, `ui.open`, `ui.resolve` and `ui.status`. An eighth call, `command.register`, comes from the `command` group. The plugin making these calls is the `diff` mod, whose `session.start` hook registers `/diff`; a session where another `/diff` is listed leaves the plugin idle.